Messages from other participants are arriving in a design-review tool, and the engineer on the receiving side sees only long wide strings of braces and quotes. She has to turn each one back into numbers and act on it according to its kind.

For the Zoom Video SDK on Windows, the partner-built Zoom plugin in Anthropic's knowledge-work-plugins repository shows how in its example for the command channel, which exchanges custom data between participants:

```cpp
void HandleJsonCommand(const std::wstring& cmd) {
    std::string narrowStr(cmd.begin(), cmd.end());
    
    Json::Value root;
    Json::CharReaderBuilder builder;
    std::istringstream stream(narrowStr);
    
    if (Json::parseFromStream(builder, stream, &root, nullptr)) {
        std::string type = root["type"].asString();
        Json::Value data = root["data"];
        
        if (type == "position") {
            int x = data["x"].asInt();
            int y = data["y"].asInt();
            // Handle position update
        }
    }
}
```

`HandleJsonCommand` first narrows the wide string to a `std::string` and wraps it in a `std::istringstream`. It parses that stream with `Json::CharReaderBuilder` and `Json::parseFromStream`. Only when parsing succeeds does it read `root["type"].asString()` and branch on it. For the sample `"position"` type, it takes `x` and `y` from `root["data"]` with `asInt()`.